**Some plugin templates in claude-for-legal point to `references/`, but I can't find that folder in the plugin directories. Should I just move it in?**

Don't move it silently. In Anthropic's `claude-for-legal` repository, `references/` holds shared templates (company-profile, dashboard) and lives only at the repo root. It is not shipped inside any plugin directory. Several of the plugin `CLAUDE.md` files, which are practice-profile templates, refer to `references/` as if it were shipped there, so the mismatch you found is real.

The root CLAUDE.md of the repository already records it, calling it "a known gap, not a thing to silently move," and lists the directory among the things contributors should leave alone.